# How to stop Claude Code from continuing after a usage limit

In an interactive session signed in with a claude.ai subscription, Claude Code v2.1.234 or later waits by default when a usage limit interrupts a task, then resumes the task after the limit resets. This behavior is called automatic continue. You can stop a single wait or switch the feature off.

**Stop the current wait.** Use any one of these:

1. Press `Esc` while the prompt is empty.
2. Press `Ctrl+C`.
3. Run `/rate-limit-options` and choose **Don't continue automatically**.

A line beginning `Automatic continue cancelled` confirms that it worked. The task then stays stopped until you send a prompt, or until you open `/rate-limit-options` and choose the row beginning **Wait here, then continue automatically**. The cancel covers only the current reset window: Claude Code won't start another wait by itself in that window, but the following window starts fresh.

**Switch the feature off.** Open `/config` and turn off **Continue automatically at usage limit**, or set `autoContinueAtUsageLimit` to `false` in your user settings. A one-line form does the same job and also works with `-p`:

```text
/config autoContinueAtUsageLimit=false
```

That `key=value` form works in one direction only. It can't turn the setting back on, because the setting grants unattended execution.

**Check what kind of wait is running.** Turning the setting off ends a wait that Claude Code started on its own, and so does a reset time that moves past 24 hours. Neither event stops a wait that you picked from `/rate-limit-options`, which keeps counting down. To end that one, cancel it directly.